**Showing users their limits in Claude Desktop on 3P**

To let people view their own limits and receive a notice as they approach one, the self-hosted LLM gateway behind Claude Desktop on third-party (3P) has to supply usage information. This doesn't apply to deployments whose gateway credential is a static API key, since the usage endpoint goes unused there. A gateway is free to omit the feature. The endpoint that provides it is `GET /api/oauth/usage`.